**How a review finding reaches a fixer**

Before a fixer changes code in a language migration, the finding behind the change has to be confirmed. It starts with one of two reviewers assigned to the unit, each in its own context, each presuming the work is wrong and modifying nothing. The finding must point to a rule or a source line. A disagreement between the pair goes to a third reviewer, whose default verdict is not-confirmed. Anthropic's Claude Code Migration Kit sets out this arrangement in its CLAUDE.md, in the standing rule on adversarial, separate, read-only reviewers.